**Q: I'm new to this. What needs to be pinned down before the client-report skill in anthropics/financial-services starts building a report?**

Step 1 of the client-report skill, which ships in Anthropic's meeting-prep-agent plugin, sets five report parameters. The first is the client name and household. Next is the reporting period, which can be a quarter, YTD (year to date), annual or a custom range. The third is the accounts covered: all accounts or a specific one. Then comes the benchmark that returns are compared against, with the listed options being the S&P 500, a 60/40 blend or a custom benchmark matching the IPS (investment policy statement). The last parameter is firm branding, meaning the logo, colors and disclaimers.